**Q: My parser assumes the content of a web search tool result from the Claude Messages API is always a list of results. Safe assumption?**

It isn't safe. In the Claude Messages API, `WebSearchToolResultBlockContent` is a union of two shapes: an array of `WebSearchResultBlock` objects, each with `type: "web_search_result"`, or a single `WebSearchToolResultErrorObject`. A parser needs a branch for the error object as well as for the array. The input counterpart, `WebSearchToolResultBlockParamContent`, has the same two-way split with different types: an array of `WebSearchResultBlockParam` or a `WebSearchToolRequestErrorObject`. The two error types have similar names, with `Result` in the first and `Request` in the input one.